Deliberateness in three decisions marks the companies with the biggest returns from AI, according to Anthropic. Those decisions are how AI is taught to employees, where it gets applied, and what the company builds next. Anthropic stated this view on April 30, 2026, near the end of its article "Building AI agents for the enterprise."